A music teacher with no engineering background has an AI-written lesson-booking app that works. He asks a friend whether having an AI check the code for holes is enough before students sign up.

Anthropic's Founder's Playbook gives a qualified answer. It says Claude can do a useful first-pass security review of AI-generated code and will catch a meaningful fraction of common vulnerabilities, and it calls this a good habit to build into the loop before shipping. It also warns that the review is not a substitute for security tooling or, at higher stakes, a human reviewer. In the guide's words, founders who treat it as one "are the ones who end up in the breach stories." He should run the Claude review as his first pass, still use security tooling, and add a human reviewer if the stakes are higher.